**Questions about where Claude Tag's memory notes apply**

Claude Tag keeps memory notes that it can use in later threads. There are two kinds: channel notes and workspace notes.

*Will a channel note from one channel be used in another?*
No. Claude uses channel notes in later threads of the same channel only. Each channel has its own, whether it is public or private.

*What about direct messages?*
A DM has notes of its own, and they are for you alone.

*Can something from a private channel become a workspace note?*
Claude adds workspace notes only from public channels.

*Do private channels benefit from workspace notes?*
Yes. Claude can use workspace notes in every channel, and that includes private ones.

*What belongs in workspace notes?*
They hold things that apply to the whole workspace, such as an organization-wide naming rule. Claude is designed to save there only what is useful in every channel and what no channel would mind everyone in the workspace reading.

*How do I see what Claude has learned about my channel?*
Ask it directly:

```
@Claude what do you remember about this channel?
```

*Do notes stay accurate?*
They can go out of date as the organization changes, since Claude keeps adding notes as it works. Fix a wrong entry by restating it:

```
@Claude remember for this channel: [corrected version]
```

Remove a stale entry by naming its topic:

```
@Claude that's outdated, forget the entry about [topic]
```